**I'm running a single agent, so why am I getting `session.thread_status_running`? I believed thread events were multiagent only.**

That event isn't limited to multiagent use. Each Claude Managed Agents (beta) session emits `session.thread_status_running` for its primary thread, signaling that the thread began executing. What multiagent sessions add is cross-posting: transitions of child threads appear on the primary stream as well.

Two related events are worth handling. `session.thread_status_idle` says that a thread completed its turn and is waiting for input, and it includes `stop_reason` (`stopReason` in Java and PHP, `StopReason` in C# and Go). `session.thread_status_rescheduled` says that a thread ran into a transient error and is retrying automatically.